**Q: After I fix routing for someone in Claude for Government, do I have to go back and delete them from the unplaced-user lists by hand?**

No. Once a person is placed in an organization, their entries are cleaned up automatically. This applies to both lists on the tenant's Identity and access page: **Rejected sign-ins**, which records people who tried to sign in and were turned away, and **Synced, not routed**, which shows SCIM directory entries not yet linked to an account.

The **Clear** and **Clear all** buttons in Rejected sign-ins are still there if you want to delete records yourself, but you don't need them for someone who has been placed.